`anticipation` and `obviousness-combination` are the two invalidity-only mapping labels in the `/claim-chart` skill of Anthropic's litigation-legal plugin. The skill defines `anticipation` as every claim element appearing in a single reference, arranged as claimed, citing *Net MoneyIN, Inc. v. VeriSign, Inc.*, 545 F.3d 1359 (Fed. Cir. 2008). It defines `obviousness-combination` as a secondary reference supplying the missing element, with a motivation to combine required under *KSR Int'l Co. v. Teleflex Inc.*, 550 U.S. 398 (2007).